A video studio's agent renames clips in an editing suite. The developer has pasted an approval prompt into each action method and wants one place where an editor sees what is about to happen.

The beta computer toolset in the Claude Python and TypeScript SDKs offers that place: a `confirm` function passed to the constructor of the driver, the class that operates the desktop. It takes a `BetaComputerConfirmContext` and returns a boolean. The tool's name is `context.member`, and its input is `context.input`.

```python
from anthropic.tools.computer import BetaComputerConfirmContext

def confirm(context: BetaComputerConfirmContext) -> bool:
    return ask_user(f'Allow the "{context.member}" tool?')

desktop = MyDesktop(display, confirm=confirm)
```

`MyDesktop`, `display`, and `ask_user()` are the developer's own. For TypeScript, the type comes from `@anthropic-ai/sdk/helpers/beta/toolsets`, the fields are `ctx.member` and `ctx.input`, and the call is `new MyDesktop(display, { confirm })`.